Priya, a financial analyst at an insurance firm, regularly asked Microsoft's research assistant to work through long questions for her. She had heard that Anthropic's models could now run it and wanted to know which one, and whether it would switch on by itself.

As of the September 24, 2025 launch of Claude in Microsoft 365 Copilot, Researcher, Microsoft's reasoning agent, could be powered by Claude Opus 4.1. The change was a matter of choice: once users opted in, they could select Claude as their preferred model for in-depth work in Researcher. The opt-in came through Microsoft's Frontier Program and applied to Microsoft 365 Copilot licensed customers. Priya would also need her organization's admin to enable access to Anthropic models in the Microsoft 365 admin center.